Dr. Okafor's veterinary clinic wants its booking system to create a Zoom call for each remote follow-up, hosted by the vet on duty. Lena, the freelancer building it, authenticates with the account's own credentials, with no person signing in, and wonders what to put in the URL where the host belongs.

That setup is Server-to-Server OAuth, and the Zoom plugin's "Meeting + Webhooks + OAuth Refresh Orchestration" guide (partner-built, anthropics/knowledge-work-plugins) has a runtime note for it: when creating a meeting this way, pass an explicit host `userId` or email instead of relying on `me`. The guide's `createMeeting(tokenBroker, userId, payload)` function takes the host as an argument and places it in the path:

```ts
return fetch(`https://api.zoom.us/v2/users/${encodeURIComponent(userId)}/meetings`, {
  method: 'POST',
  headers: {
    Authorization: `Bearer ${token}`,
    'Content-Type': 'application/json',
  },
  body: JSON.stringify(payload),
});
```

Lena passes the on-duty vet's user ID or email address as `userId`.